The web fetch tool's list of allowed URL sources on the Claude API leaves out three kinds of content. Claude's own output is one. The system prompt is another. The third is the results of server-side tools other than web search and web fetch, for example code execution, the MCP connector, or tool search. A URL seen only in those places cannot be fetched. For a link kept in the system prompt, the fix is to repeat it in a user message as well.